**Code review: a comment about web fetch and zero data retention**

A pull request adds a Python tool definition for Claude's web fetch tool, which retrieves webpages and PDFs in Messages API requests:

```python
# Web fetch is ZDR eligible, so every version qualifies by default
# and nobody keeps the URLs.
fetch_tool = {"type": "web_fetch_20260318", "name": "web_fetch"}
```

**First finding: "every version qualifies by default" is wrong.** Web fetch is eligible for zero data retention (ZDR), with restrictions for Covered Models. `web_fetch_20260318` is later than `web_fetch_20260209`, though, and versions from that one on are not eligible for Legacy ZDR or EFS ZDR by default. The cause is dynamic filtering, where Claude writes and runs code to keep only relevant parts of fetched content. That feature is available with Claude 4.6 and later models and Claude Mythos Preview.

**Second finding: "nobody keeps the URLs" is wrong.** The publisher of a fetched site might hold on to request data, including URLs and request metadata, under its own policy.

**Suggested change.** If the team wants dynamic filtering and its lower token use, keep the definition and correct the comment. If the intent was to run without filtering, set `allowed_callers`:

```python
# Dynamic filtering is off. Site publishers might retain request data.
fetch_tool = {
    "type": "web_fetch_20260318",
    "name": "web_fetch",
    "allowed_callers": ["direct"],
}
```

**Note on portability.** Either definition works on a Microsoft Foundry deployment hosted on Anthropic, where all web fetch versions are supported through the Messages API. Neither suits a Foundry deployment hosted on Azure, which is limited to `web_fetch_20250910`.